**Why a large first Claude request can report almost no input tokens**

A long prompt sent to the Claude Messages API for the first time, with prompt caching breakpoints on the tools, system instructions, documents and last user message, produces a distinctive usage report. Nothing is read from the cache, so `cache_read_input_tokens` shows 0. Hardly anything follows the fourth breakpoint, and only those trailing tokens count toward `input_tokens`, leaving it near 0. The tools, instructions, documents and conversation history are all being written to the cache, and their combined count appears in `cache_creation_input_tokens`.